**Configuring Claude Desktop without pushing a device profile**

A systems engineer at a university, Tomás, has been asked to roll out Claude Desktop on a third-party cloud. He would rather not push a configuration to every laptop through device management software, and he has no wish to keep a separate server running to hand out settings.

The Enterprise Admin Console removes both chores. In the beta that Anthropic announced on September 8, 2026, admins can manage Claude Desktop on third-party clouds from this web console without pushing an MDM (mobile device management) profile or running a bootstrap server. Each person's app gets its settings at sign-in instead.

His colleague in another faculty already relies on MDM profiles and wonders whether she must switch. She doesn't have to: the console is optional, and MDM profiles and bootstrap servers still work.